Faster replies from a Claude API application say nothing about whether the answers are still as good. Any latency change, caching and streaming included, has to be checked against an eval before it is trusted, since none of them is free. With no eval in place, changes stay proposals and their impact on quality is unknown. A project in that position can have an eval built with this command:

```
/claude-api build-eval
```